**My custom tool is called `check_policy`, so I planned to put `"check_policy"` in `allowed_tools`. Is that the right name in the Claude Agent SDK?**

The reference also includes the name of the MCP server that holds the tool. With the server registered as `mcp_servers={"expense": policy_server}`, its `check_policy` tool is referenced as `mcp__expense__check_policy`, with double underscores between the parts. In Python, the same string goes in the `allowed_tools` of `ClaudeAgentOptions` and in the `tools` list of a subagent's `AgentDefinition`:

```python
approver = AgentDefinition(
    description="Approves expenses under policy limits.",
    prompt="You approve expense submissions that are within policy.",
    tools=["mcp__expense__check_policy"],
)
options = ClaudeAgentOptions(
    mcp_servers={"expense": policy_server},
    allowed_tools=["Agent", "mcp__expense__check_policy"],
    agents={"approver": approver},
)
```

The middle part, `expense`, is the dictionary key in `mcp_servers`, not the Python variable name `policy_server`.